An uncertainty instruction tells Claude when to admit that it cannot give a confident answer, and it can name two separate triggers. The first is Claude being unsure about some aspect of the task. The second is the supplied material lacking necessary information. A prompt for analyzing a merger and acquisition (M&A) report covers both in one line:

```text
If you're unsure about any aspect or if the report lacks necessary information, say "I don't have enough information to confidently assess this."
```

Either condition leads to the same fixed reply, which helps keep false information out of the analysis.